A clean baseline, in a Claude API preserved-thinking migration, is an existing eval score from runs that got no 400 errors from the preserved-thinking check. On models such as Claude Fable 5.1 and Claude Haiku 5.5, that check recomputes the record of the system prompt, tools and earlier messages behind each replayed `thinking` block and requires a match. The three-arm protocol, an eval experiment for validating the migration, reuses today's score as Arm 1. If the check returned 400s during those runs, the score does not qualify as clean.